**A release mismatch after moving to a newer MCP tunnel version**

Picture an engineer who built tunnel images for the network's forward proxy some time ago and is now verifying a different release with cosign. The earlier images belong to another release than the one under verification, so they can't simply be carried over. For a Claude Enterprise MCP tunnel, the required step is to rebuild the forward proxy images on the release that is being verified.